`name: runc`, placed under `runtimeClass` in `cma-values.yaml`, points the sandbox chart of self-hosted Claude Managed Agents at the Kubernetes RuntimeClass for the standard container runtime. `cma-values.yaml` is the sandbox values file, and the entry is added once that class has been created:

```yaml
runtimeClass:
  name: runc
  create: false
```

The second value, `create: false`, has a stated purpose on Amazon EKS, where it stops the chart from creating a class of its own.